The grant-writing season is over at a wildlife conservation nonprofit, and its developer wants Claude to lose the research tools in the fundraising channel. The tools come from a Bundle, Claude Tag's named set of access for Claude in Slack.

Each attachment of a Bundle to a channel or workspace is a Bundle target, and deleting the target detaches the Bundle. With the Python SDK, the target's `btgt_` ID goes first and the Bundle's `capp_` ID goes in `bundle_id`:

```python
client = anthropic.Anthropic()

deleted_target = client.beta.organization.claude_tag.bundles.targets.delete(
    "btgt_011CZkZpBv9yQd6wKhAr8MnU1CZkZwPd5fSj8tMxUr3ZcH",
    bundle_id="capp_011CZkZjLP1cWxj5EtMmdgbq",
)

print(deleted_target.bundle_target_id)
```

Only that single attachment is removed. If the Bundle is also attached to the nonprofit's workspace, Claude keeps the access through that route. The Claude Tag API is a beta for Claude Enterprise organizations only, and the Enterprise Admin API key needs the `write:claude_tag` scope to make this change.